**Caching a multi-turn conversation with Claude**

A conversation sent to Claude often holds several turns, with user messages and Claude's own assistant replies alternating. The work done on all of those earlier turns can be stored and reused, whichever role wrote them, as long as a follow-up request repeats them without changes. What makes this possible is that a prompt caching breakpoint, set with `"cache_control": {"type": "ephemeral"}` on a block, reaches back across message boundaries and covers everything that precedes it, assistant messages included.